`cache_control` injection by a proxy must be switched off when you upgrade self-hosted Claude Managed Agents from 0.16.0 or earlier. The case concerns traffic from your server to your inference provider: if a proxy on that route adds `cache_control` to model calls, the calls that the new release makes can fail. The remedy is a change to the proxy, made by default while the old release is still running.